Two of the partners that accept OpenTelemetry traces from the Claude API and the Anthropic SDK are control planes, and their descriptions differ in emphasis. Governance built in alongside observability, in an agentic control plane, identifies Snowflake. Evaluation joined with observability, in a unified AI control plane, identifies Databricks. They are named destinations rather than required ones, since Claude traces can go to any platform that accepts the OpenTelemetry Protocol (OTLP).